**Q: Wouldn't it help the judge to have context? In my Claude API eval I head one answer "Written by our staff" and the other "Model output", so the LLM knows what the standard looks like.**

That context biases the verdict. Label deference is the risk that a judge goes along with a response's label when it should be weighing the content. An LLM judge should not be told which response is the "human" one, and the same goes for "reference" and "baseline".

Strip those headings and present the two texts under neutral names, such as Response 1 and Response 2. Keep the mapping to their origins in your own harness, where the judge can't see it.